Two updates sit in the queue for a ski resort's lift-status agent, which runs on Kubernetes. One changes only the last digit of the version, and the other is the jump to 0.20.0 from an older line. The engineer wonders whether guests lose the agent both times.

For self-hosted Claude Managed Agents, the two cases differ. A patch release, where only the third number changes, carries no database migration. It needs no backup and none of the release-specific "From" changes, and on Kubernetes the servers can stay up. That last allowance is specific to Kubernetes.

The larger upgrade needs a planned maintenance window, because the server is unavailable while releases are switched. Preparation comes earlier: extract the new release and give it a copy of the current settings before the window opens.